Claude Haiku 5.5 has two price tiers on the Claude Platform, set by prompt length. Prompts of 100K tokens or fewer cost $0.10 / MTok (per million tokens) for input, $0.50 / MTok for output, $0.01 / MTok for cache reads and $0.125 / MTok for cache writes. Prompts over 100K tokens cost $0.50 / MTok for input, $2.50 / MTok for output, $0.05 / MTok for cache reads and $0.625 / MTok for cache writes. The cache prices reflect prompt caching with a 5-minute TTL (time to live).